A developer of a command-line code-review tool finishes its sign-in flow by sending the browser back to the user's own machine. He worries that nobody can own `localhost`, so he has considered routing the callback through his website.

He doesn't need that detour. In a Linked billing app, the Claude Platform OAuth beta feature that bills Claude API usage to a linked customer, redirect URIs on `localhost`, `127.0.0.1`, or `[::1]` count as local. They are exempt from the rule that redirect URIs sit on the homepage's domain, and the Claude Console skips them when checking domain proof.

One consequence remains after launch. Editing a local redirect URI on a live app still sends the app to Anthropic's review, which limits new connections to test users until approval. Organizations with invoiced billing are the exception, because no change triggers a review for them.